**We run on Claude Platform on AWS in a couple of regions, and my usage report looks far too small. I thought one call returned the whole company's usage?**

On Claude Platform on AWS it doesn't. A single request to the Usage and Cost Analytics API covers the workspaces of one region only, so you are probably looking at part of your traffic. List every region your code uses, run the query once for each, and add the results together. Do this for both endpoints: `GET /v1/organizations/analytics/usage` for tokens and `GET /v1/organizations/analytics/cost` for spend. Keep the date range identical across the regional requests so the sum describes one period.